**Q: I'm tidying up our Claude Desktop on 3P config and keep seeing keys that start with `cowork`. Were some of them renamed? Is there a list?**

Six managed-configuration keys for Claude Desktop on 3P (third-party deployments) got new names in Claude Desktop 19.28495.0:

| Newer name | Earlier name |
| - | - |
| `allowedEgressHosts` | `coworkEgressAllowedHosts` |
| `taskSessionRetentionDays` | `coworkSessionRetentionDays` |
| `workspaceVmDiskSizeGB` | `coworkVmDiskSizeGB` |
| `workspaceVmIpv6Enabled` | `coworkVmIpv6Enabled` |
| `workspaceVmEdrPackagePath` | `coworkEDRIntegration` |
| `workspaceVmEdrVendorId` | `coworkEDRIntegrationVendor` |

Swapping the prefix won't get you there in every case, as `coworkEDRIntegration` becoming `workspaceVmEdrPackagePath` shows. Versions before 19.28495.0 need the earlier names, while later versions read both. Update every device before you move a setting to its newer name.